**Q: I'm new to running a service, and "no person in the path" makes me nervous. Where do humans actually get a say when Claude monitors production?**

People no longer have to start the work, but they still triage and review it. Stage 6 (Maintain) of the AI-native SDLC playbook keeps three human controls in the autonomous monitoring loop. First, a service owner triages and approves the findings that Claude writes up, choosing to fix now, schedule or dismiss. Second, any change that results goes through the normal PR review gate, like other code. Third, the agent may trigger only runbooks that were approved in advance, such as the `rollback-deploy` runbook in the playbook's example. At the highest tier, 3σ (three standard deviations above a metric's mean), a PR or a pre-approved runbook is the only way Claude may act.